A team building a homework-feedback product on Claude Platform on AWS wants to look through what its agent did in past runs without writing code. One developer wonders whether visual inspection must be switched on, or whether it works only with certain models.

The tool for this is the session viewer for Claude Managed Agents, found in the Claude Console. It is always on for Managed Agents, so there is no setting to enable. Its status is beta on every model, and that holds on both the Claude API and Claude Platform on AWS.

The required beta header is `managed-agents-2026-04-01`. Beta headers give access to experimental features before they join the standard API. To use the viewer, a Developer or Admin opens `platform.claude.com/sessions` and selects a session.